**Checking permit portals from Amazon Bedrock (bedrock-runtime)**

Contractors using a construction-scheduling app want to know when a city permit changes status. The developer's scraper breaks because the portals draw their tables with JavaScript, and the app already calls Claude through Amazon Bedrock (bedrock-runtime).

Claude's browser use tool suits this job: Claude navigates, reads and clicks pages in a browser that the application runs. On bedrock-runtime it is available through the Messages API for Claude Fable 5.2, Fable 5.1 and Fable 5; Claude Mythos 5.2 and Mythos 5.1; Claude Opus 5.6, Opus 5.5, Opus 5 and Opus 4.8; Claude Sonnet 5.6, Sonnet 5.5 and Sonnet 5; and Claude Haiku 5.5.

The developer picks one of those thirteen models and adds this entry, which has no `name`, to `tools`:

```json
{"type": "browser_toolset_20260801"}
```

Whatever a portal page supplies is untrusted input.